When work on a Neon project should be kept isolated, a copy-on-write branch is the means offered for it, and Claude can create one on request. Claude can likewise provision Auth and the Data API. These abilities come from the Neon connector, available in the Claude marketplace on claude.com, which lets users manage their Neon projects through natural language commands.